**Keeping dates as precise as the note**

If a clinical note says only "June 2020", the extracted value should stay `"2020-06"`, with no made-up day added. Anthropic's clinical-note-extract skill, published in anthropics/healthcare, sets this rule for all dates: precision follows the note. The validation pass can then confirm that a `value` parses as a date at the note's level of precision, using the check kind called `date`, which needs no parameters:

```json
"check": {"kind": "date"}
```